"What do I have to collect from the person filling this in?" asked a developer at a solar installer. She was designing an intake form through which team leads request that Claude get access to a monitoring portal.

The form feeds the request that adds a credential to a Claude Tag Bundle through the Claude Tag API, a beta open only to Claude Enterprise organizations. Three fields are required. `display_name` is a string that names the credential. `allowed_hosts` is a list of strings giving the hosts that get it. `auth` is an object with the secret and settings for one credential type. The fourth field, `path_prefixes`, is an optional list of strings that narrows the credential to certain paths; when it is omitted, every path gets the credential.

Acceptance is all or nothing. One refused field means the API stores nothing, so the form can be corrected and resubmitted.